**Are Claude's thinking blocks still an experimental thing that only works on Anthropic's own API? We deploy through Microsoft Foundry.**

No. Thinking blocks, the content blocks that carry Claude's reasoning in a Messages response, have stable status, and Microsoft Foundry is one of the supported platforms. They are stable on each of these:

- Claude API
- Amazon Bedrock
- Amazon Bedrock (bedrock-runtime)
- Claude Platform on AWS
- Claude Models on Google Cloud, Anthropic managed
- Claude Models on Google Cloud, Google managed
- Microsoft Foundry

The feature is also eligible for zero data retention (ZDR). That eligibility has a condition attached: restrictions apply to Covered Models.